`wp-admin` is one of the three components included in the Wordpress MCP plugin in the Claude marketplace. It handles WordPress site administration through the MCP Adapter. According to its listing, it should be used when a user asks to "check site status", "manage users", "update settings", "check plugins", "review site health" or "manage comments", among other requests.